New to a large manufacturer, Farid knows colleagues only by name. He wants Claude Desktop to find the right person before starting a Teams chat, and to tell him who that person reports to. His administrator added `User.Read.All` alone, and nothing changed.

Two optional scopes of the local Microsoft 365 connector work together here. `People.Read` enables the people search, which resolves a name to a user before starting a Teams chat. Its results include each person's phone numbers, department, office, and company. `User.Read.All` adds each person's manager to those results and has no effect without `People.Read`. The administrator therefore lists both in the `scope` field. `User.Read.All` requires tenant-admin consent, granted in Microsoft Entra before it is listed, and Claude Desktop 19.9903.0 or later, since earlier versions reject the whole entry.